The Implementation Guide for HIPAA Entities, published on the Anthropic Trust Center, holds the contractual list of Eligible Services under Anthropic's Business Associate Agreement (BAA). The BAA covers Anthropic's HIPAA-ready services for commercial customers, such as the first-party API and Claude Enterprise plans. Not every API feature is covered, and the Implementation Guide gives the full list of eligible and non-eligible features.